**Do I have to send the `ce-plugins-2026-09-01` beta header to validate a marketplace repository? I assumed the call fails without it.**

No, it's optional. Validate Plugin Marketplace Repository (`POST /v1/organizations/plugin_marketplaces/validate_repository`, in the Plugins API for Claude Enterprise organizations) accepts `anthropic-beta: ce-plugins-2026-09-01` but doesn't require it. There is one condition: a request that leaves out the beta header must send the `anthropic-version` header. This request has no beta header and meets the rule:

```bash
curl https://api.anthropic.com/v1/organizations/plugin_marketplaces/validate_repository \
    -H 'Content-Type: application/json' \
    -H 'anthropic-version: 2026-10-21' \
    -H "Authorization: Bearer $ANTHROPIC_API_KEY" \
    -d '{"repository_url": "https://github.com/example-org/example-marketplace"}'
```

Code that already sends the beta header can keep doing so.